# Decision guide: getting usage figures out of Claude for Government

**Does the Analytics API fit the need?** It fits when an organization owner or a team wants token usage or estimated cost in its own tools. The API is read-only, works over HTTP, is in beta, and uses the metering behind the Analytics page. It does not fit a need to see what people asked Claude, since it returns no conversation content, no files, and nothing that users type.

**Which key?**

| Need | Key |
| - | - |
| One organization | An admin API key from that organization's admin portal |
| Several organizations, by member or by hour | One admin API key in each organization, because each reads only its own |
| Several organizations, whole UTC days, no members | A tenant usage key, created by a tenant administrator |

**How should the rows be cut?** With an admin API key, two query parameters decide this independently.

- For time, `time_bucket_width=1d` gives a row per UTC day and `1h` gives a row per hour, and either one requires `ending_at`. Leave the parameter out when one figure for the whole range is enough.
- For dimensions, `group_by[]` takes any of `actor`, `product`, and `model`. Leave it out to get a total. The value `actor` means the member, and it is the way to get figures with each member's name and email address.

**Should former members count?** A report on current members can add `exclude_deleted_users=true`, which works only together with `group_by[]=actor`. It drops the usage of members who have since been deactivated or are now in another organization, so the totals fall. A report on everything the organization consumed should leave it off.